**`user_profile_id` and its neighboring fields**

`user_profile_id` names the customer in a pushed authorization request, the back-end call that starts a Linked billing approval (Claude Platform OAuth, beta). Beside it, `connection_type` and `connection_auth_target` mark the request as Linked billing, and `redirect_uri` is the one registered for your app. This Python excerpt, with `state` generated beforehand, omits the PKCE challenge and client assertion fields that the request also carries:

```python
fields = {
    "response_type": "code",
    "client_id": "clid_01ABcDeFgHiJkLmNoPqRsTuV",
    "redirect_uri": "https://app.example.com/claude/billing/callback",
    "scope": "billing:attribution",
    "connection_type": "organization_shared",
    "connection_auth_target": "platform",
    "user_profile_id": "uprof_01HV9Z",
    "state": state,
}
```